**Pretty sure the `type` field on TestDino releases rejects anything except the lowercase canonical value. Can you confirm?**

That is stricter than what the `testdino-releases` skill says. According to that skill, which belongs to the TestDino plugin, the `type` parameter in the TestDino release tools accepts either the display form or the canonical form of a value, so the display form is allowed. The skill does state a preference, though: "canonical lowercase values are safest." When Claude has a choice between the two forms, the canonical lowercase one is the option the skill regards as the least risky.